**`event_start` and `event_delta` on thread streams**

`event_start` and `event_delta`, the preview events of Claude Managed Agents (beta), have the same shape on a session thread stream as on the session-level stream. As a result the accumulate-and-reconcile pattern applies as written: collect fragments by `(event_id, index)`, then discard them in favor of the buffered `agent.message` with the matching `id`. An accumulator is the object or map holding those fragments. Run one accumulator instance for each stream connection.